# How to build a multi-step MCP workflow into a Claude Code plugin command

Anthropic's plugin-dev toolkit, in the `anthropics/claude-plugins-official` repository, offers a "Multi-Step Workflow" pattern for commands that chain several Model Context Protocol (MCP) tool calls. It appears in `tool-usage.md`, a reference of the mcp-integration skill.

**1. Write the five steps into the command.**

```markdown
Steps:
1. **Setup**: Gather all required information
2. **Validate**: Check data completeness
3. **Execute**: Chain of MCP tool calls:
   - Create parent resource
   - Create child resources
   - Link resources together
   - Add metadata
4. **Verify**: Confirm all steps succeeded
5. **Report**: Provide summary to user
```

Information is gathered and checked for completeness before the chain begins. Inside Execute, the parent comes first and metadata comes last, with child creation and linking between them. Success is confirmed before the user receives a summary.

**2. Diagnose any call that fails.** The guide's checklist for failing tool calls asks whether authentication is valid, whether the parameters fit the tool's schema, and whether every required parameter was supplied. It also directs developers to the logs from `claude --debug`.

**3. Review the command against the guide's six requirements.** According to its conclusion, effective MCP tool usage in plugin commands and agents requires the following:

1. Understanding tool schemas through `/mcp`.
2. Pre-allowing tools in commands appropriately, which is done by listing them under `allowed-tools` in the command's frontmatter.
3. Handling errors gracefully.
4. Optimizing performance with batching and caching.
5. Providing good UX (user experience) with feedback and clear errors.
6. Testing thoroughly before deployment.